**Which plans get Purview label blocking in Claude? Any exclusions?**

Sensitivity label blocking, which keeps Claude from working with Microsoft 365 content that carries Microsoft Purview sensitivity labels you choose, is in beta for Enterprise plans. An Enterprise plan alone isn't enough, because several kinds of organization are excluded. You can't use it if your organization has enabled HIPAA, or if it has FERPA terms or zero data retention terms. Hybrid deployments are also excluded, as are government and national clouds. Check your organization against each of these conditions before you plan to connect a Microsoft Entra tenant to Claude.